**One set of rules for the terminal and the editor**

Omar administers developer tools for a game studio. Half the programmers use the Claude Code CLI and half use VS Code, and he has started drafting a second set of rules for the editor users.

He can drop the draft. The Claude Code VS Code extension picks up permission rules, such as `ask` and `deny` entries for particular tools, from the same places as the Claude Code CLI: the user, project, and local settings files, plus the organization's managed settings. Rules that Omar places in managed settings therefore reach the extension too.

A programmer who wants to add a rule personally has two routes. One is to type `/` in the prompt box at the bottom of the chat panel and select **Permissions**. The other is to edit `~/.claude/settings.json` directly.